On a Friday afternoon, an operations director's company, which relies on Claude Enterprise for daily work, finds Claude failing across several departments. She needs something faster than the ordinary support queue and also wants to see how the platform itself is doing. Two resources apply. For a business-critical outage, organization owners and admins on qualifying Enterprise plans have prioritized options in Anthropic's support messenger; these options are tied to both the role and a qualifying plan. Separately, Anthropic's status page is always available and shows platform status. She can look at the status page first, then, as an owner or admin on a qualifying plan, open the messenger and use the prioritized options.